**I called `with_options()` on my Anthropic Python client with just a conversation ID, expecting it to add to my tracing settings, but my content mode was lost. What happened?**

`with_options()` returns a copy of the client and replaces the `open_telemetry` option as a whole, without merging it into your existing OpenTelemetry settings. To keep them, unpack `client.open_telemetry` first and then add the ID:

```python
message = client.with_options(
    open_telemetry={**client.open_telemetry, "conversation_id": "conv_42"}
).messages.create(
    model="claude-opus-5-6",
    max_tokens=1024,
    messages=[{"role": "user", "content": "Hello, Claude"}],
)
```

The copy now carries the original settings plus `conversation_id`, which links several calls into one conversation and is written to `gen_ai.conversation.id`.